**Requests for an Infor M3 write**

An Infor M3 write request, such as asking to release an MO (manufacturing order), is not carried out by the Claude for Manufacturing plugin. The plugin's ERP connector file, `shared/erp-connectors.md`, tells the skill to respond with a draft of the change for a person to make in M3. The skill also has to say that nothing was changed.